**Q: Can I click through the setup at admin.claude.com just to have a look, then back out if we don't like it?**

Don't start setup as a trial. Enrollment in Claude's centralized management (in beta on Enterprise plans) can't be undone, and it can complete as soon as someone starts setup. If the person starting it administers every organization under the company's parent organization, the parent is enrolled immediately.

An eligible admin of any child organization, meaning any individual Claude organization under the parent, can start enrollment. Eligible admins are the Primary Owner of a Claude Enterprise or Team organization and the Admins of a Console organization. If you hold one of those roles, begin only once your company has decided to enroll.